**Someone on my team says Claude Opus 4.5 has already been shut off. True?**

Not yet. On the Claude API, Claude Opus 4.5 has the status "deprecated," which means it still functions but is no longer recommended. The shutdown your teammate has in mind is retirement, and that has its own date. The timeline has three points:

- Released: November 24, 2025
- Deprecated: November 23, 2026
- Retires: January 22, 2027

Requests to Claude Opus 4.5 keep working during the deprecation period, so nothing broke on November 23, 2026. The date to plan around is January 22, 2027. The recommended replacement is Claude Opus 5.6, and there is a migration guide covering what changes when you move from Claude Opus 4.5 to it.